**Metadata fields in a Claude Code plugin's `plugin.json`**

`description`, `author`, `homepage`, and `repository` are the fields in `plugin.json` that hold the metadata users see for a Claude Code plugin. An author fills them in before the first release and also adds a `README.md` at the plugin root. The value of `homepage` must parse as a URL, so plain text that is not a URL does not fit in that field.